**What line items should my cost spreadsheet have for Claude Managed Agents? And can I use one cache-read percentage for all our models?**

Plan for two main charges: tokens and session runtime. Every token that a Claude Managed Agents session consumes is billed at the model's standard per-token rate, and runtime is a separate charge on top. Prompt caching multipliers apply to session tokens identically.

A single cache-read percentage won't work, because the cache read price differs by model. Claude Opus 5.6 charges $4 per million tokens (MTok) for base input and $0.20 / MTok for cache hits, while Claude Opus 5 charges $5 / MTok and $0.50 / MTok. Give each model its own row. On Amazon Bedrock, AWS bills the sessions and Anthropic's Managed Agents rates don't apply.